Customer Support, a plugin in the Claude marketplace, has five slash commands. `/triage` categorizes and routes tickets, `/research` looks up answers across connected tools, and `/draft-response` writes customer-facing replies. `/escalate` builds escalation briefs, while `/kb-article` creates self-service content from resolved cases.

```
/triage
/research
/draft-response
/escalate
/kb-article
```